Automatic use and composition are two parts of how Agent Skills (folders of instructions, scripts and resources) work in the Claude Messages API. Automatic use means that Claude loads and applies a Skill from the request's `container` when that Skill is relevant to what was asked. Composition means that several Skills work together on a complex workflow, such as analyzing sales data with `xlsx` and creating a presentation with `pptx`.